A newspaper reporter is puzzled that a booming part of Texas could have so many hungry households, and she needs numbers for her story. The Claude customer case study on Montgomery County Food Bank describes both sides. It calls Montgomery County, Texas the fourth-fastest-growing county in the United States, a place where master-planned communities sit beside rural food deserts. According to the case study, about one in six residents and one in four children experience food insecurity. It also gives a single-month figure from a government shutdown, when the food bank served its neighbors more than 115,000 times in one month. The reporter should note that this number counts times served, and she should attribute all of the figures to the case study.